Each `image` entry in the rendered manifests of a Claude Enterprise MCP tunnel chart should carry a digest that you verified. The one exception is an image that you built on a verified one for a forward proxy, which has your own digest. Produce the manifests from the directory containing `values.yaml`, filling in the verified chart version and digest, and then review `rendered.yaml`.

```bash
helm template mcp-tunnel \
  oci://us-docker.pkg.dev/anthropic-public-registry/charts/tunnel:<chart-version>@<chart-digest> \
  -n mcp-tunnel \
  -f values.yaml > rendered.yaml
```